A review server started in the background has to be shut down once Claude has no more use for it. The command for this targets the process ID that was stored in the shell variable `VIEWER_PID` at launch, and it sends error output to `/dev/null`:

```bash
kill $VIEWER_PID 2>/dev/null
```

The server in question is the eval viewer, which shows a skill's test results to the user. The instruction to kill it comes from skill-creator, Anthropic's skill-building skill in the claude-plugins-official GitHub repository.